A word-frequency report at an interior-design marketplace has odd top results: the same stock wording recurs across staff Claude sessions, and nobody typed it. The developer also finds that her footnote renderer never has any references to display.

She is analyzing local session transcripts, meaning sessions on users' machines, from the Compliance API on Claude Platform for Claude Enterprise. These transcripts use stand-ins for some omitted material. Where an image or other binary content was left out, a placeholder `text` block appears. The system prompt is not returned, and a marker message stands in for it. Citation metadata on `text` blocks is left out of local session transcripts as well.

The analysis should skip placeholder blocks and the marker message, since neither is user or assistant wording. The footnote renderer can be removed for local sessions, and the real system prompt cannot be recovered from the transcript.